**Whenever several async Claude streams are open, my ordinary async calls stall until a stream finishes. Java SDK, with one fixed-size pool passed for both executors. Related?**

Very likely. In the Anthropic Java SDK, the same bounded executor should not go to both `completionExecutor` and `streamHandlerExecutor`. The first starts async requests, processes responses and runs chained callbacks. The second runs handlers for async streams, and each async stream holds one of its threads until the stream ends. With a shared pool of eight threads, for example, eight open streams could take all of them and delay every other async call.

Give the two settings different executors. For `completionExecutor`, `Executors.newVirtualThreadPerTaskExecutor()` works on Java 21 or later, and `Executors.newCachedThreadPool()` works on earlier versions.